The ClickUp plugin for Claude, listed in the marketplace on claude.com, provides four tools whose names refer to tasks: `getTaskById`, `createTask`, `updateTask` and `searchTasks`. A fifth tool, `addComment`, is there for adding comments. These five belong to a list of 13 tools, and the plugin's description says users reach its features through natural language commands.